A vault, in Claude Managed Agents (beta), contains credentials for MCP (Model Context Protocol) server URLs that an agent declares. It is attached at the session level: `client.beta.sessions.create` accepts `vault_ids`, an array naming one or more vaults. The TypeScript example assumes an existing `agent` with declared MCP servers, an `environment` and a `vault`.

```typescript
const session = await client.beta.sessions.create({
  agent: agent.id,
  environment_id: environment.id,
  async_tools: { type: "enabled" },
  vault_ids: [vault.id],
});
```